**Code Mode before and after Claude Code 2.1.329**

Code Mode is the Claude Code mode in which a script makes tool calls. Release 2.1.329 loosened several of its restrictions and added one new refusal.

| Situation | Earlier behavior | From 2.1.329 |
|---|---|---|
| OpenTelemetry events and metrics are enabled | Turning Code Mode on was not supported | It can be turned on, and each tool call the code makes sends its events |
| Tracing is enabled | Code Mode stayed off | Code Mode still stays off |
| Telemetry, nonessential traffic or feature flags are turned off | Code Mode did not start | Code Mode starts |
| A PreToolUse hook errors | The script's tool call was refused | The call is not refused, as outside Code Mode |
| A script declares its own `log`, `preview` or `sleep` | The script was refused | The script runs |
| A script reads a line range over 256 MiB | The read could use gigabytes of memory | The read is refused |

Two rows come with a control. An administrator who does not want Code Mode starting under the wider conditions can keep it off in managed settings. For the hook row, a command, HTTP or MCP tool hook that must refuse is given this setting:

```json
"onFailure": "block"
```

The change behind the last row also fixed reads of very long lines timing out.